**Keys that gained MDM and local-file support in Claude Desktop v1.25927.0**

An administrator deploying Claude Desktop through MDM or a local configuration file gained three more settable keys on 2026-08-04. Release v1.25927.0 opened those two routes alongside delivery from a bootstrap server, the remote configuration route, which remained available. The keys covered by this change were `deploymentDisplayName`, `deploymentDisplaySubtitle`, and `claudeAiImport`.